**Can I string-match "revoked" to flag churned customers?**

*My plan: whenever a 401's message contains "revoked", mark that account as disconnected in our CRM. We use linked billing on the Claude API.*

That rule would flag customers who are still linked. In Claude Platform linked billing (beta), refreshing a customer's OAuth tokens also revokes the access token that came before. A request that still carries the older token can therefore get a 401 `authentication_error` with "revoked" in `error.message` while the connection, the record tying the customer's Claude organization to one of your user profiles, remains in place.

Retry with the newest access token, or refresh. Send the customer to link again only if their profile shows as **Unlinked**, you hold no refresh token for them, or the refresh returns `invalid_grant`.